Anthropic isn't the only party that can get to MCP servers exposed through a Claude Enterprise MCP tunnel. Reachability alone is sufficient: a process in your network that can reach the tunnel's proxy can reach the servers behind it as well. The cause is that the proxy doesn't authenticate its caller. Among the threats that the tunnel's TLS session leaves open, this one is known as callers in your network.